**What is the "Migration to AWS" plugin for Claude, and does it cost anything?**

Migration to AWS (migration-to-aws) is a plugin listed in the Claude plugin marketplace on claude.com, and its listing describes it as a no-cost tool. It assesses three things about your current cloud provider: usage, geography and billing data. From that assessment it estimates AWS services and pricing and compares them with what you have now. It then makes a recommendation, which can go either way: migrate to Amazon Web Services, or continue with the provider you already use.